Just the friendly label got logged when a developer at a trivia-night hosting platform wrote the first draft of her key registration code. Sketching the follow-up calls, she sees that the label isn't the value they ask for.

On Claude Platform, adding a customer-managed encryption key (CMEK) through the Admin API creates an external key, and the response has this shape:

```json
{
  "type": "external_key",
  "id": "ekey_<id>",
  "display_name": "<friendly-name>"
}
```

The `id` is the external key ID, which both remaining steps use. In the Python SDK, the object returned by `client.organization.external_keys.create()` exposes it as `external_key.id`. She saves that value, passes it to `client.organization.external_keys.validate()`, and later supplies it as `external_key_id` in `client.organization.workspaces.update()` to attach the key to a workspace. That attachment can't be undone.